**A colleague's Python script prints something like `sesn_01... 125` after starting a Claude Managed Agents session. Are we authorizing $125 per run?**

No, that cap is $1.25. The output matches this pattern from the Managed Agents beta, where the session is created with a spending budget:

```python
session = client.beta.sessions.create(
    agent=agent.id,
    environment_id=environment.id,
    budget={
        "type": "limit",
        "max_list_cost": {"amount": "125", "currency": "USD"},
    },
)
print(session.id, session.budget.max_list_cost.amount)  # sesn_01... 125
```

The first printed value is the session ID. The second is the ceiling on list cost (usage priced at public list rates), read back from `session.budget.max_list_cost.amount` and expressed in whole US cents. A $125 cap would have been set as `"12500"`. On Amazon Bedrock, most session samples need changes.